A small game studio generates dialogue drafts for side characters with Claude. The developer who set up the integration has left, and the producer asks his replacement where the studio's plan and payments are looked after. The replacement has been piecing the answer together from forwarded emails.

The studio is on Claude Models on Google Cloud (Anthropic managed), the Claude API operated by Anthropic and reached through a Google Cloud project. Its subscription and billing are managed in Google Cloud Marketplace, at console.cloud.google.com/marketplace. That is also where the subscription begins: setup starts by finding the **Claude Models on Google Cloud (Anthropic managed)** listing, clicking **Subscribe**, and completing the purchase flow, which requires permission to purchase in Marketplace on the billing account.

If the replacement has a billing question that needs a person, Google Cloud Support handles it.